**`BetaManagedAgentsSpanOutcomeEvaluationOngoingEvent`**

`BetaManagedAgentsSpanOutcomeEvaluationOngoingEvent` is a periodic heartbeat on the Managed Agents session event stream of the beta Claude API. It is emitted while an outcome evaluation cycle is in progress, between the corresponding `span.outcome_evaluation_start` and `span.outcome_evaluation_end` events. The heartbeat distinguishes an evaluation that is actively running from one that is stuck.